A support-tooling engineer named Wen has connected Claude Code to her team's ticket system through a server she configured. Today she asks Claude to look up a ticket and suspects the connection isn't working. Her habit so far has been to send test requests and guess from the answers.

The server she set up is an MCP server, named after the open standard MCP, and Claude Code has a command for checking on it directly. In the session, she types:

```
/mcp
```

The `/mcp` command checks MCP server status, which answers her question without trial requests. It is the targeted choice when she already suspects an MCP server. If she weren't sure where the fault lay, the broader `/doctor` command would run an automated check of the installation, settings, extensions, and context usage.